Box-office staff at a theater company sign in to their seating-chart MCP server through a login service that lives on the same private network. The developer connecting it to Claude Enterprise wonders whether that login service, and a handy test server with no sign-in, should be reachable too.

In a Claude Enterprise MCP tunnel, each reachable server gets a route, which is a name plus an internal URL. Route only to MCP servers that require OAuth and, if sign-in needs it, to their authorization server. The test server therefore stays off the list.

The login service is the authorization server. It needs its own route for OAuth sign-in through the tunnel in two cases: when it is inside your network, or when its source-IP allowlist blocks Anthropic. The theater's service is internal, so the developer adds routes for both the seating-chart server and the login service.